An online plant shop's catalog-cleanup agent stalls partway through its work. No error appears, and the developer has been restarting sessions to get past it. The agent runs on Claude Managed Agents (beta header `managed-agents-2026-04-01`), and the last tool event in the session contains `"evaluated_permission": "ask"`.

That field marks a paused tool call, which waits until the client answers it. Three event types can carry it: `agent.tool_use`, `agent.mcp_tool_use` for tools on an MCP server, and `agent.custom_tool_use` for custom tools that the client runs. The shop's event handler should check `evaluated_permission` on all three types. When the value is `ask`, it POSTs a `user.tool_confirmation` event to `/v1/sessions/$SESSION_ID/events`, with the paused event's `id` as `tool_use_id` and `result` set to `allow` or `deny`. The answer comes from a person or the shop's own rule, and is `deny` when nobody is watching.